A tag such as `(seen 3×: INC-nnn, INC-nnn, INC-nnn)` or `(seen 1×, unverified)` shows which past incidents support a row mined for an oncall-kit triage playbook, and Anthropic's kit requires this provenance on each such row. The rows sit in reference files, one for each failure class (a cluster of incidents sharing a symptom). A file holds symptoms, generalized versions of queries people really ran, a correlation table, pointers to known causes in `lessons.md`, and escalation hints. Claude drafts them from the pattern in `skills/triage/references/test-failures.md` during Phase 1 of the `oncall-setup` skill.